**For capacity planning: how wide is the model choice on each platform for compaction with preserved thinking?**

The count varies by platform. This beta feature lets thinking blocks in the turns you keep after an API-written summary stay valid, and it runs through the Messages API everywhere it's offered.

- Nine models: the Claude API, Claude Models on Google Cloud (Google managed), and Microsoft Foundry (hosted on Anthropic).
- Seven models: Claude Platform on AWS, which lacks Claude Mythos 5.2 and Claude Mythos 5.1.
- Four models: Amazon Bedrock, and also Microsoft Foundry (hosted on Azure).

The two four-model lists aren't identical. Both contain Claude Opus 5.5, Claude Sonnet 5.5 and Claude Haiku 5.5. Amazon Bedrock's fourth is Claude Fable 5.1, while Azure-hosted Foundry's fourth is Claude Sonnet 5.6.